When paid media must capture high-intent leads, search ads (SEM) fit, with medium effort. Awareness and retargeting can be served by display/programmatic at low-medium effort, or by social ads at medium effort, which also handle lead generation. Sponsored content, another medium-effort option, combines lead generation with thought leadership. Relationship building and brand work fall to events and sponsorships, the one paid channel rated high effort. Anthropic's marketing plugin records these five matches in the Channel Selection Guide of its campaign-plan skill.